Monitoring errors and stop reasons won't reveal that Claude Fable 5.2 wrote `"Conversation Topic 3"` where the schema's enum says `"Conversation topic 3"`. The request finishes like any other, so the mismatch is visible only in the returned value, usually at the opening letter of a word after a space. It can occur in JSON outputs and in strict tool use. This silent difference is the enum value capitalization behavior of structured outputs on Claude 5.5 and earlier models, which include Claude Mythos Preview.